Sofia finishes a long refactor and asks Claude Code for a cloud review with `/code-review ultra`. It declines at once with `Diff is too large for ultrareview`, and she worries that the attempt cost her one of her free runs.

It didn't. An ultrareview examines the diff between her branch and the base branch in a cloud session, and that diff has size limits. When it exceeds them, both `/code-review ultra` and the `claude ultrareview` subcommand refuse before the cloud session starts. A refused review doesn't use a free run and doesn't bill usage credits.

One detail explains why her diff is larger than her commit history suggests: the measurement includes uncommitted and staged changes as well as committed work. To get the review through, Sofia can pass a closer base branch, such as `/code-review ultra develop`, or split the change into smaller branches.